Scores on a pub-trivia app's live leaderboard occasionally vanish when two answers arrive together. A generic "review this code" helper comments on naming and style and wanders into unrelated files.

Define a dedicated specialist in Claude Managed Agents (beta). Its `description` tells the lead agent that it is a read-only reviewer for race conditions, deadlocks, lost updates and retry/idempotency bugs. Its `system` prompt confines it to the files it is pointed at, names the bug patterns to hunt, and fixes the report format: file:line, the triggering interleaving and a suggested fix, or a plain statement that it found nothing. In the Python SDK:

```python
reviewer = client.beta.agents.create(
    name="Concurrency reviewer",
    description="Read-only reviewer for race conditions, deadlocks, lost updates, and retry/idempotency bugs. Give it the changed file paths and the invariants that must hold.",
    model="claude-sonnet-5-6",
    system="Review only the files you are pointed at. Look for unsynchronized shared state, lock ordering, non-atomic read-modify-write, retries without idempotency. Report each finding as file:line, the interleaving that triggers it, and a suggested fix; say plainly if you found none.",
    tools=[{"type": "agent_toolset_20260401",
            "default_config": {"enabled": False, "permission_policy": {"type": "auto"}},
            "configs": [{"name": n, "enabled": True} for n in ("read", "glob", "grep")]}],
)
```